Redaction in the Anthropic Terraform provider's logs, which `TF_LOG_PROVIDER=DEBUG` enables, has a defined scope. Within logged API requests and responses, it hides the provider's own credentials and each field that the schema marks as sensitive. Anything outside that scope stays as it is, so a secret placed in another field or repeated in an error message can still show. Check the log before you share it.